Automatic payment on a sales-assisted Claude Enterprise plan charges future invoices to a card. The organization requests it from its Anthropic account manager, who arranges it with Anthropic's billing team. It cannot be turned on in Organization settings > Billing, since the payment method settings there apply only to self-serve Enterprise plans. The timing of payment also changes: the card is charged on the invoice date, not at the end of the payment term.